**Sending the definition itself in a `tool_addition`**

On Microsoft Foundry, Claude Platform on AWS, Claude Models on Google Cloud (Anthropic managed) or the Claude API, a tool added between turns can arrive with its whole definition in place of a `tool_reference` that merely names it:

```python
{"role": "system", "content": [
    {"type": "tool_addition", "tool": {"type": "tool_definition", "definition": {...}}},
]}
```

Computer use and browser use are excluded during the beta and must be added by reference. The beta header that permits this form, and that covers mid-conversation tool changes in general on those platforms, is `inline-tools-2026-09-15`.